**How many phases will the Modernization Brief have, in what order, and can I get them as a Gantt chart?**

Expect 3–6 phases and no Gantt chart. The code-modernization plugin's modernize-brief command orders the brief's Phased Sequence according to the kind of move. A cross-stack rewrite follows strangler fig ordering, with the lowest risk and fewest dependencies first. An uplift, meaning a newer version of the same stack, goes build-graph leaf-first, so libraries come before the apps that use them, subject to three uplift overrides.

The phases are drawn as a Mermaid `flowchart LR` showing sequence and dependencies. A `gantt` is ruled out because it encodes durations, which the plan deliberately does not claim.